An account executive has both a prospect's name and a LinkedIn link, and he wonders which one will be used. Under the Apollo plugin's enrich-lead skill, Claude uses both. The skill tells Claude to pass all available identifiers to `mcp__claude_ai_Apollo_MCP__apollo_people_match`, the Apollo tool that matches a person and returns their details, after warning that the call consumes 1 Apollo credit.

Each identifier has its own parameter:

- `first_name` and `last_name` if the name is known
- `domain` or `organization_name` if the company is known
- `linkedin_url` if a LinkedIn URL is provided
- `email` if an email is provided

Claude also sets `reveal_personal_emails` to `true`. For the account executive, that means `first_name`, `last_name` and `linkedin_url` all go into one call.